Does a hillclimb eval report on Claude Platform contain every tool payload in full? Not when the payload exceeds 24 KB. Past that size, the embedded data carries a shortened version along with a pointer that leads to the trace file. A 30 KB payload, for instance, is over the threshold and is affected. This clipping is a rule of the `report.html` embed, the data packed inside the HTML report.